**Can I run my tagging script from a laptop that's registered as trusted so that it reaches device-protected claude.ai projects?**

That won't work. A project in the new projects experience can be protected so that people use it only on a device they registered as trusted, but an Admin API key isn't tied to any device, wherever the script runs. A request for that project's tags through the project tag endpoints (beta, header `ce-project-tags-2026-10-09`) returns the same `404` error you would get for a deleted project. The tags themselves are intact: a protected project keeps them even though the key can't reach them. Avoid treating that `404` as proof of deletion, and note that no API shows which projects are protected.